**In a Claude Code `marketplace.json`, is a plugin's relative path counted from the `.claude-plugin/` folder where the file sits?**

No. A relative-path plugin source is a string naming a directory inside the marketplace, and it resolves from the marketplace root, which is the directory that contains `.claude-plugin/`.

```json
{ "name": "formatter", "source": "./plugins/formatter" }
```

This entry points to `<root>/plugins/formatter`. The string must start with `./`, unless you write a bare name, which resolves under the directory set in `metadata.pluginRoot`. A lone `"."` means the root itself. A path containing `..` fails validation. Relative paths also need Claude Code to have the marketplace's files, so they can't resolve when the marketplace comes from a `url` marketplace source, and a `settings` marketplace source rejects them.